**How to set up measurement for an enterprise AI pilot**

Anthropic's Enterprise AI Transformation Guide covers pilot measurement in "Step 1: Lay the foundation." Before launch, the guide has teams agree on success metrics, which typically span four dimensions: adoption, efficiency, quality and satisfaction. The steps below describe how it recommends following those metrics once the pilot is running.

1. **Automate collection wherever possible.** The guide gives two reasons: automated data collection ensures measurement accuracy, and it reduces the burden of manual reporting. It adds a hint that this task is itself a great use case for AI.

2. **Deploy usage analytics.** These should track every AI interaction. Four things are worth recording: time spent, features accessed, tasks completed, and error rates encountered.

3. **Track the metrics weekly.** A weekly look catches issues early. The guide suggests considering regular stakeholder reviews that translate raw metrics into actionable insights, supported by weekly dashboards. A dashboard should highlight adoption trends, for instance showing that customer service adoption grew week over week. It should also identify the user segments that are struggling and flag any quality issues.

4. **Review monthly.** The longer interval serves a different purpose, which is identifying trends.

5. **Adjust on evidence.** Changes to the approach should rest on data rather than assumptions.

According to the guide, this pattern of weekly tracking, monthly review and data-based adjustment creates accountability while building confidence in an organization's AI initiatives.